A substitute covering a sixth-grade class has five minutes to compare what three groups will be doing. Three long paragraphs would be hard to scan side by side.

In the math teacher plan produced under the `k12-lesson-differentiation` skill (anthropics/k12-teacher-skills), Tier Design must be ONE `table` block, never three labeled paragraph stacks. Its columns are Below (Group A), At (Group B) and Above (Group C). It has four rows:

- **Grounded in**: the prerequisite for Below, the forward standard for Above, and "—" for At.
- **Scaffolds / extension**: fragments, at most 25 words per cell.
- **Conferring move**: one specific prompt per tier.
- **Worksheet tasks**: at most 40 words per cell.

A cell may hold "—" where a field doesn't apply to that tier. The substitute can read across a row to compare groups or down a column to follow one group.